**I'm writing a runbook entry for "Claude Tag refused to remove the channel" in our Terraform pipeline. What branches does it need?**

Two, and the error tells you which one applies (Claude Tag API beta, Claude Enterprise organizations only).

**Error code `slack_channel_enabled`:** Claude is on in the channel. Apply `enabled = false` on the channel resource, then remove the channel in a later apply.

**A `400` that carries no code:** The channel has a setting that keeps the API from removing it. Turning Claude off changes nothing here. Stop managing the channel, with a `removed` block or with `terraform state rm` before deleting the resource block, and ask an organization owner to remove it in claude.ai.